A pool cleaning service keeps the containers that let Claude read route sheets on one office machine. Its developer has removed the old certificate files and asks where the new token goes. With a Claude Enterprise MCP tunnel on Docker Compose, the setup token from an Owner is pasted at a prompt while setup runs from the deployment directory:

```bash
(
  printf 'Setup token: '; read -rs API_TOKEN; echo
  export API_TOKEN
  docker compose run --rm -T -e API_TOKEN setup </dev/null
)
```

The setup component writes its certificate authority (CA) and the proxy's server certificate to `data/`. It keeps a CA that it finds there, which is why a setup-created CA is deleted before this step. The log ends with `init completed successfully`. If setup fails, correct the error and run it again before going on.